**`session_thread_id` on `user.mcp_elicitation_response`**

`session_thread_id` on the `user.mcp_elicitation_response` event in Claude Managed Agents on Amazon Bedrock (beta) holds the id of the child thread that waited for the answer to an MCP elicitation, an MCP server's request that a person act. The field is a string beginning with `sthr_`, or null. It is null if the primary thread made the tool call. It can also be null in the response to a send-events request, for an answer that the service did not apply. The event itself is in the primary thread's stream.